The `ref` field of a Claude Code `github` marketplace entry names a branch, tag, or commit SHA. On an owner-wildcard entry (`"<owner>/*"`, v2.1.223 or later) in the `strictKnownMarketplaces` allowlist, `ref` follows the exact-entry rules: an entry that has a `ref` matches only sources with that exact ref, and an entry that has none matches only sources that specify no ref. In the `blockedMarketplaces` blocklist, an owner-wildcard entry with no `ref` blocks all refs of the repositories it matches.